**Q: I ran `claude plugin tag` for my Claude Code plugin and it said the tag was created, but my remote doesn't have it. Did something fail? How do I tell what actually happened?**

Check whether you passed `--push`. A successful run prints a line like this, with your plugin's name and version:

```
Created tag secrets-vault--v2.1.0
```

Without `--push`, the command leaves the push to you and prints the `git push` command to run. Run that command to send the tag to the remote.

With `claude plugin tag --push`, the output also includes `Pushed to origin`, which is your confirmation that the tag went out. For that form, run it from the plugin directory with an `origin` remote configured to receive the tag.